Up-to-date Claude API reference material, SDK documentation, and best practices can reach Claude by two routes. Inside Claude Code they are already present, since the skill that carries them is bundled. Elsewhere, the environment has to support Agent Skills, and the developer installs from the open-source repository at https://github.com/anthropics/skills. On both routes the Agent Skill is named `claude-api`.